File checks are a beta part of Inference hooks, which are available only to Claude Enterprise organizations. They check files that members upload on claude.ai. In organizations that have **Check files** on, a `file` event fires for a covered file before it is stored, and the organization's AI security server (an HTTPS service it or its security vendor operates) allows or denies the file. File checks cover only some uploads, and they do not cover every way that content reaches Claude.